**Plays and their six stages**

Plays are the core of Claude Academy's AI-native SDLC playbook, where SDLC stands for software development lifecycle. They are grouped into six stages: Plan, Design, Build, Test, Deploy and Maintain. The playbook describes these stages as non-linear, and together they cover the complete lifecycle. "The CLAUDE.md," for example, is a play in the Build stage.